Multi-factor authentication enabled by default, an absence of default passwords, and transparent reporting of vulnerabilities together make a reasonable minimum bar, according to Anthropic. The three items are CISA's pledge commitments, and Anthropic cites them as a floor for organizations preparing for attackers who use AI to move faster. They appear under the advice to adopt Secure by Design practices in Anthropic's article "Preparing your security program for AI-accelerated offense."